**Q: I assumed the CDN script and the npm package for Zoom's web Meeting SDK were the same API delivered two ways. Is that so?**

They are different APIs, according to the `build-zoom-meeting-sdk-app` skill in the Zoom plugin for Claude (anthropics/knowledge-work-plugins). The distribution you pick determines the global object, the kind of view and the calling style:

| Distribution | Global Object | View Type | API Style |
|---|---|---|---|
| CDN (`zoom-meeting-{ver}.min.js`) | `ZoomMtg` | Client View (full-page) | Callbacks |
| npm (`@zoom/meetingsdk`) | `ZoomMtgEmbedded` | Component View (embeddable) | Promises |

Client View is the full-page Zoom UI, and Component View is a customizable UI that embeds the meeting in a div. If you want `ZoomMtgEmbedded` and Component View, the skill says to use npm instead of the CDN.